**Q: Out of curiosity, someone mentioned a 24-hour cache behind Claude's strict tools. Does that cache hold my conversations?**

It holds only the JSON schema. Strict tool use on the Claude API (`strict: true` on tools) runs through a grammar pipeline, and that pipeline caches the schema for up to 24 hours since last use. The period counts from the most recent use of the schema, not from the first. Your prompts and Claude's outputs are not stored. As for zero data retention (ZDR), the feature's eligibility is listed as qualified, and restrictions apply to Covered Models, so check whether the model you call falls into that category before treating the feature as covered by ZDR.